**`In this session there's a way around` in Claude Code**

`In this session there's a way around`, followed by `the watch's limits`, `these limits`, or `my limits`, appears during a Claude Code watch, Claude's continuing work on a pull request after `/ship` or `/steward`. It means that something in your session, such as a rule, a hook, a plugin, or the sandbox, lets some commands past the limits on the watch. The text after the message names that setting. Type `/permissions` in a terminal session, or open your settings files, to see your rules. `/steward stop` ends the watch while you decide what to do.